**Q: I only handle board minutes and consents. Will the setup for Anthropic's corporate-legal plugin drag me through a pile of M&A questions anyway?**

No. The cold-start-interview skill, which sets up the corporate-legal plugin in the GitHub repository anthropics/claude-for-legal, opens by finding out which kinds of corporate work you do. Its opening line reads: "Before I ask about your specific workflows, I want to understand which areas of corporate work are actually live for you. That way I only set up what you need and skip the rest." The practice areas are M&A, Board & Secretary, Public Company and Entity Management, and the interview asks targeted questions only for the ones that are active for you.